**Seeing `API Error: 400 ... This organization has been disabled.` in Claude Code, and it doesn't mention any env var. Now what?**

Find out which credential was sent, then swap it out. The API rejected the request because that credential belongs to a disabled organization, and a message starting with `API Error: 400` points to credentials other than `ANTHROPIC_API_KEY`, such as your saved login or a key from an `apiKeyHelper` script. In a Claude Code session, run:

```text
/status
```

That shows the credential in use, which is the one to replace. When it turns out to be a saved login, either sign in with a different account or contact support.